Renewing a single sign-on credential in a Claude Team, Enterprise or Console organization differs by connection type, although both paths begin with "Manage SSO" in the Authentication section. With OpenID Connect there is no certificate to look for, so the fix is to swap the expired client secret for the new one that the Identity Provider supplies. With SAML, the certificate information is what changes, and it is updated by clicking "Edit" in the section called Metadata configuration.